**Planning a bulk tagging job**

Tagging 500 projects through the Claude Admin API takes at least 500 requests, because a request names a single project. Adding 200 values to a tag key's list takes 200 requests, one per value. A developer using the project tags beta should size the job with that volume in mind, since all of those calls count toward the organization's Admin API rate limit.